**Three messages in and too late to switch**

Marcus, a sales trainer working in Claude Desktop, is role-playing a fictional customer. Three messages in, he realizes he doesn't want the invented job title and company to become part of what Claude knows about him.

Claude's memory can be turned off for a single chat, but only before the first message. Once a chat starts, the setting can't be changed, so Marcus needs a new chat. The steps are the same on the web and Claude Desktop:

1. Start a new chat.
2. Click "+" in the message box.
3. Click "Memory" to turn it off for this chat.
4. Send the first message.

After that first message, a crossed-out memory icon appears next to the chat title, which confirms the setting took effect. Chats with memory on show no icon, so Marcus can tell the two kinds apart at a glance.